**Q: Demo in an hour. The `report.html` from my Claude app eval looks good apart from one column of zeros under cost. Can I share it and mention the glitch verbally?**

**A:** Hold it back. Output with a zero in a column that should never be zero should not be shown; stop and fix the cause first, since it signals a runner bug. Numbers from an eval of a Claude app need a sanity check before they are presented anywhere, whether in a chat message, in `metrics.md`, or in `report.html`. The test is that every metric on every row is both present and plausible. A `cost_usd` of `$0.00` fails it, as do a `latency_s` of `0.0` and an empty `usage`.